A code search with `find_standard_statement`, a Learning Commons Knowledge Graph tool, takes this form in the `k12-lesson-plan-creation` skill:

```
find_standard_statement(code=<code>, academicSubject="<subject>")
```

The match is by prefix, so it covers the code itself and everything beneath it. A leaf code such as `3.NF.A.1` brings back only that standard. A parent code such as `2.OA` brings back `2.OA` together with all `2.OA.*` standards. The skill uses this search when a code is named in the lesson being worked from or by the teacher.